**How Claude API rate limits grow from Start to Scale**

Each usage tier gives the Claude Messages API a standard allowance of requests per minute (RPM), input tokens per minute (ITPM), and output tokens per minute (OTPM). The figures fall into three patterns. Models that follow the same pattern have equal numbers, which does not by itself mean they share a pool.

*Pattern A* covers Claude Opus 5.6/5.5, Claude Sonnet 5.6/5.5, and Claude Haiku 5.5. *Pattern B* covers Claude Opus 5, Opus 4.x (4.8, 4.7, 4.6, and 4.5), Sonnet 5, Sonnet 4.6, and Haiku 4.5. *Pattern C* applies to Claude Fable 5.2 and, as a second set of limits, to Claude Fable 5.1 with Fable 5.

| Pattern | Tier | RPM | ITPM | OTPM |
| --- | --- | --- | --- | --- |
| A | Start | 4,000 | 2,000,000 | 400,000 |
| A | Build | 10,000 | 5,000,000 | 1,000,000 |
| A | Scale | 13,000 | 10,000,000 | 2,000,000 |
| B | Start | 1,000 | 2,000,000 | 400,000 |
| B | Build | 5,000 | 5,000,000 | 1,000,000 |
| B | Scale | 10,000 | 10,000,000 | 2,000,000 |
| C | Start | 4,000 | 500,000 | 100,000 |
| C | Build | 10,000 | 1,500,000 | 300,000 |
| C | Scale | 13,000 | 4,000,000 | 800,000 |

Patterns A and B differ only in RPM. The gap narrows from fourfold on Start to twofold on Build, and to 13,000 against 10,000 on Scale. Pattern C matches A on requests and has smaller token allowances on every tier.

Above Scale lies the Custom tier. An organization reaches it by contacting sales through the Rate limits page of the Claude Console (`platform.claude.com/spending/rate-limits`), the same page that displays current limits. Organizations on Claude Models on Google Cloud (Anthropic managed) or Claude Platform on AWS use **Request higher limits** on that page if it is shown.